One shared Claude client serves every feature of a wedding-planning site, but the seating-chart feature needs an extra retry that the others don't. The developer's first idea is to construct a second client. The Anthropic C# SDK offers `WithOptions` for this: it applies modified settings to a single call, reuses the same connection and thread pools, and leaves the original client untouched.

```csharp
using Anthropic;
using Anthropic.Models.Messages;

AnthropicClient client = new();

MessageCreateParams parameters = new()
{
    MaxTokens = 1024,
    Messages = [new UserMessageParam { Content = "Suggest a seating plan" }],
    Model = Model.ClaudeOpus5_6,
};

var message = await client
    .WithOptions(options => options with { MaxRetries = 3 })
    .Messages.Create(parameters);
```

Swapping in `Timeout = TimeSpan.FromSeconds(42)` or `ResponseValidation = true` follows the identical pattern. Four settings can go either on the `AnthropicClient` itself or through `WithOptions`: `MaxRetries` (retry count), `Timeout` (request timeout), `StreamIdleTimeout` (allowed silence on a started stream) and `ResponseValidation` (upfront type checking).